# Glossary: five terms for mid-conversation edits under Claude API prompt caching

**Prefix match.** The Claude API caches the rendered prompt in the order `tools`, `system`, `messages`. A change at one position invalidates everything after it, so the cache-preserving forms below sit inside `messages`, after the cached prefix.

**Mid-conversation system message.** This is a `{"role": "system", "content": "..."}` entry that replaces a rewrite of the top-level system prompt. It needs no beta header and runs on Claude Opus 4.8, 5, 5.5 and 5.6, Fable 5, 5.1 and 5.2, Mythos 5, 5.1 and 5.2, Sonnet 5.5 and 5.6, and Haiku 5.5.

**`tool_addition` / `tool_removal`.** These blocks add or withdraw tools without editing the top-level definitions, which would force a full cache rebuild. Either beta header enables them: `mid-conversation-tool-changes-2026-07-01` or `inline-tools-2026-09-15`. The models are the same as above, and Claude Sonnet 5 is excluded.

**Turn-scoped reminder.** A system message carrying `clear_at: "next_user_message"` replaces injecting a reminder and deleting it on the next request. It stays in the transcript. The model list matches mid-conversation system messages, but the beta header `mid-conversation-system-clear-at-2026-08-21` is required.

**Effort message.** An empty-content system message changes effort in place of the top-level setting:

```
{"role": "system", "content": [], "output_config": {"effort": ...}}
```

It requires the beta header `mid-conversation-output-config-2026-07-01` and supports Claude Opus 5, 5.5 and 5.6, Sonnet 5.5 and 5.6, Fable 5.1 and 5.2, Mythos 5.1 and 5.2, and Haiku 5.5 (thinking on only).

**Dropped thinking block.** The API removes such a block on a request, for example when it is replayed to a model that cannot read it, or through a history-editing-check `drop_block`. The messages cache changes from the block's position onward, while the tools and system caches stay intact.